An operations lead at a small radio station does not want her server checking again and again whether a long transcription job has finished. She would rather the service call her system.

The Zoom Scribe batch pipeline in the partner-built Zoom plugin for Claude (anthropics/knowledge-work-plugins) allows either polling `/jobs` or waiting for a webhook. Its submit example configures the webhook in the notifications object of the request body, which has two fields, `webhook_url` and `secret`:

```json
"notifications": {
  "webhook_url": "https://example.com/webhooks/scribe",
  "secret": "replace-me"
}
```

Both values are placeholders. She replaces the example.com address with her own endpoint and swaps `"replace-me"` for a real secret. The same example's JavaScript function `verifyZoomWebhook(rawBody, timestamp, signature, secret)` takes a secret as its last argument when checking the signature of an incoming webhook.